A data engineer notices that her team's requests don't say where inference should run. She would like to see which location the Workspace applies in that case, which locations it permits, and where its data is stored.

The `data_residency` attribute answers all three. It is part of each item returned by the `anthropic_beta_workspaces` data source in the Anthropic Terraform provider, which is in public beta. `default_inference_geo` is applied when requests omit the parameter, and its values are "global" and "us". `allowed_inference_geos` lists the permitted inference geos; the API value "unrestricted", meaning that all geos are allowed, appears here as the one-element list `["unrestricted"]`. `workspace_geo` is the region for workspace data storage. Its only available value is "us", and it is immutable after creation.

```hcl
data "anthropic_beta_workspaces" "team" {
  ids = [var.workspace_id]
}

output "residency" {
  value = data.anthropic_beta_workspaces.team.items[0].data_residency
}
```